**Q: In my Python Agent SDK sandbox config, one domain ended up on both my allow list and my block list. Which one wins?**

The block list wins. In `SandboxNetworkConfig`, the `network` part of the sandbox settings, `allowedDomains` names domains that sandboxed processes can access without approval, and `deniedDomains` names domains they cannot access. `deniedDomains` takes precedence over `allowedDomains`. Both are `list[str]` and default to `[]`.

```python
sandbox = {
    "enabled": True,
    "network": {
        "allowedDomains": ["example.com", "example.org"],
        "deniedDomains": ["example.org"],  # blocked
    },
}
```

The allowlist has a limit to keep in mind. The built-in sandbox proxy enforces it based on the requested hostname and by default doesn't terminate or inspect TLS traffic, so techniques such as domain fronting can potentially bypass it.